**Will a token in my git remote show up in Claude Code telemetry?**

*I'm new to this. My `origin` URL has a username and token embedded in it. If I switch on repository tagging in Claude Code's OpenTelemetry export, does that get sent? Also, one session shows no repo attributes at all.*

The token stays out. With `OTEL_METRICS_INCLUDE_REPOSITORY=true` (v2.1.269 or later), Claude Code builds its `vcs.*` attributes from the `origin` remote, but credentials, query strings, and fragments in that URL never reach the values. The values are also lowercased, so match on lowercase names in your queries.

As for the session with nothing, Claude Code drops the `vcs.*` attributes in three cases: the session has no `origin` remote, the remote isn't shaped like a URL, or your home directory is the only repository enclosing the session.